Gareth, a platform administrator, is writing an onboarding note and keeps guessing which Claude Code add-on catalogs come from Anthropic by how their names sound. He wants an exact list.

These catalogs are plugin marketplaces, and Claude Code's official tier consists of these names:

- `claude-plugins-official`
- `claude-code-marketplace`
- `claude-code-plugins`
- `anthropic-marketplace`
- `anthropic-plugins`
- `agent-skills`
- `anthropic-agent-skills`
- `life-sciences`
- `knowledge-work-plugins`
- `claude-for-legal`
- `claude-for-financial-services`
- `financial-services-plugins`
- `first-party-plugins`
- `claude-tag-plugins`

Claude Code accepts these names for marketplaces sourced from `github.com/anthropics/` repositories. The names `claude-community`, `claude-plugins-community` and `healthcare` belong to the separate community tier, and every other marketplace is third-party. Gareth's note should add that an official name doesn't reveal what each plugin does, so plugins from official marketplaces still need a review before installation.